**Q: Quick audit of a single StoreConnect page. Is there a command for it in the StoreConnect Agent Skills plugin?**

There is, and it is this one:

```
/sc-theme-review
```

This command from the StoreConnect Agent Skills plugin, listed in the Claude marketplace, audits one target. The target can be a theme path, a template or a page URL, so a single page qualifies. The command returns findings that are both ranked and verified. To see the check catalog and the severity rubric, load the `storeconnect-theme-review` skill, which is where the command's description points for those two things.